Different repositories can get different levels of access from the same grant: Claude may write to the app's code while it only reads the docs. A Claude Tag Bundle expresses this split with two lists, one for write access and one for read-only access. Anything on the write access list is readable as well. Both lists can be managed with the Claude Tag API, which is a beta available only to Claude Enterprise organizations.